**Raw data and extended fields of `ZoomVideoSDKInitParams`**

`ZoomVideoSDKInitParams`, the initialization structure of the Zoom Video SDK for Windows, holds three fields of type `ZoomVideoSDKRawDataMemoryMode`, one each for video, share and audio. It also has `enableIndirectRawdata`, a boolean for indirect raw data access, and `extendParams`, a pointer to `ZoomVideoSDKExtendParams`. That second structure includes `speakerTestFilePath`. The declarations in the Zoom plugin's Windows API reference (Anthropic's knowledge-work-plugins repository) read:

```cpp
ZoomVideoSDKRawDataMemoryMode videoRawDataMemoryMode;
ZoomVideoSDKRawDataMemoryMode shareRawDataMemoryMode;
ZoomVideoSDKRawDataMemoryMode audioRawDataMemoryMode;
bool enableIndirectRawdata;          // Indirect raw data access
ZoomVideoSDKExtendParams* extendParams; // Extended parameters
```